**The `ofGitHubRepository` factory on `SessionCreateParams.Resource`**

In the Anthropic Java SDK, `ofGitHubRepository(...)` is called on `SessionCreateParams.Resource` and receives a built `BetaManagedAgentsGitHubRepositoryResourceParams`, the object describing one repository mount. It is used when a beta Claude Managed Agents session needs several GitHub repositories: each one is wrapped, and `List.of(...)` gathers the wrapped values.

```java
import java.util.List;

var api = BetaManagedAgentsGitHubRepositoryResourceParams.builder()
    .url("https://github.com/org/api")
    .mountPath("/workspace/api")
    .authorizationToken("ghp_your_github_token")
    .build();
var cli = BetaManagedAgentsGitHubRepositoryResourceParams.builder()
    .url("https://github.com/org/cli")
    .mountPath("/workspace/cli")
    .authorizationToken("ghp_your_github_token")
    .build();

var resources = List.of(
    SessionCreateParams.Resource.ofGitHubRepository(api),
    SessionCreateParams.Resource.ofGitHubRepository(cli));
```